**AWS providers in the Enterprise Admin Console**

Amazon Bedrock with IAM Identity Center and Claude Platform on AWS have the same recommended setup in the Enterprise Admin Console for Claude Desktop 3P. On the **Connection** page, set **Credential kind** to **Interactive sign-in** and fill in **AWS SSO start URL**, **AWS SSO region**, **AWS SSO account ID**, and **AWS SSO role name**.

Bedrock Mantle differs. Its recommended credential kind is **Helper script**, and the **Helper script** field takes the path of a script that prints the bearer token.